An advisor with only a custodian connected asks, "It already labels each holding by security type. Can't you just give me a rough idea of how far off target we are?"

The portfolio-rebalance-review skill of Anthropic's Claude for Financial Advisors plugin says no. A custodian's broad security type is not an asset-class sleeve, one of the categories that an allocation target is set in, and Claude must never map it to one. Sleeves come from the IPS (investment policy statement), the model or the advisor.

With the custodian as the only source and no IPS or sleeve mapping on file, the skill's data-sanity gate returns `BLOCKING` for missing sleeve tags, which the skill calls the gate working correctly. Claude asks for the target allocation and a sleeve mapping, or for the IPS, and does not work out drift, even as a what-if, until the advisor supplies them.